**What does the provider config look like for an AWS external key?**

*We use AWS KMS. When the update call returns, what should I expect to see for the provider part?*

In an example response from the Claude API's Update External Key endpoint (`POST /v1/organizations/external_keys/{external_key_id}`), the `provider_config` object, which holds the KMS provider identity and auth coordinates, shows four fields for AWS. Its `type` is `"aws"`, `kms_arn` is the ARN of the KMS key, `region` is a value such as `us-east-1`, and `role_arn` identifies an IAM role:

```json
"provider_config": {
  "kms_arn": "arn:aws:kms:us-east-1:111122223333:key/abcd1234-5678-90ab-cdef-000011112222",
  "type": "aws",
  "region": "us-east-1",
  "role_arn": "arn:aws:iam::111122223333:role/anthropic-cmek"
}
```